A support team and an engineering team may each want Claude to have their own workflows in Slack. Those workflows arrive as plugins, whose components include skills, hooks, and MCP servers, loaded into Claude's sessions. The thing that loads them, and that gives Claude tools in every channel or workspace it's attached to, is a Claude Tag Bundle. Its plugin list can be managed through the Claude Tag API, a beta available only to Claude Enterprise organizations.